Prepare the host, configure sync, and decide how to handle read-only stores and conflicts: these are the tasks that arise when a Claude Managed Agents session running on your infrastructure carries data that Anthropic stores and your sandbox keeps a copy of for the session. The worker, your process that claims sessions from the queue, downloads that data. These resources are memory stores, and the tasks make up their setup in self-hosted sandboxes, a beta feature.